**How do I set a retention period on Claude Enterprise?**

*Need the steps for limiting how long Claude stores our chats and projects.*

Custom data retention periods on a Claude Enterprise plan take three steps:

1. Log in to your Owner Enterprise plan account.
2. Set the retention period you want, which must be at least 30 days.
3. Save your changes.

You need the Primary Owner or Owner role to do this. Each month counts as 30 days when you choose a period. Review the value carefully before the last step, because saving immediately deletes any data that falls outside the new period, and that deletion is permanent.